# Troubleshooting: Error Codes from Claude's Web Search and Web Fetch Tools

**Symptom.** Code that handles Claude Messages API content blocks expects a list inside a `web_search_tool_result` block and finds an object, or an error handler written for web search meets an unfamiliar code from web fetch.

**First check: the shape of `content`.** A `web_search_tool_result` (its `tool_use_id` starts with `srvtoolu_`) has two possible forms of `content`. One is an array of `web_search_result` items with `encrypted_content`, `title`, `url` and an optional `page_age`. The other is an error object:

```json
{"type": "web_search_tool_result", "tool_use_id": "srvtoolu_q1",
 "content": {"type": "web_search_tool_result_error",
             "error_code": "query_too_long"}}
```

**Second check: which list of codes applies.** The two tools have separate error types. A `web_search_tool_result_error` has six possible values of `error_code`, and a `web_fetch_tool_result_error` has ten.

| `error_code` | Web search | Web fetch |
|---|---|---|
| `invalid_tool_input` | yes | yes |
| `unavailable` | yes | yes |
| `max_uses_exceeded` | yes | yes |
| `too_many_requests` | yes | yes |
| `query_too_long` | yes | no |
| `request_too_large` | yes | no |
| `url_too_long` | no | yes |
| `url_not_allowed` | no | yes |
| `url_not_in_prior_context` | no | yes |
| `url_not_accessible` | no | yes |
| `unsupported_content_type` | no | yes |
| `content_too_large` | no | yes |

**Fix.** Test whether search `content` is an array before iterating over it, and branch on the error object's `type` before reading `error_code`. Four codes are common to both tools and can share a handler. Two names are easy to swap: `request_too_large` belongs to web search, and `content_too_large` belongs to web fetch.